**Q: I've done dimensional modeling for a long time, and I'd bet it still matters once Claude is the one querying the warehouse. True?**

True, in Anthropic's view. Its article "How Anthropic enables self-service data analytics with Claude" (June 3, 2026) calls strong data foundations the most important aspect of making analytics agents accurate. By data foundations it means the data models, transforms, tests and tables in a data warehouse, together with the metadata describing them. The authors say that standard data engineering and data quality practices all still apply, and they name dimensional modeling, shift-left testing, and freshness and completeness checks on critical pipelines.